**When the highlighted Claude Code command looks different from what you typed**

The command that Claude Code highlights in its `/` menu can be spelled differently from the letters you entered. The reason is alias matching: in Claude Code v2.1.236 or later, a suggestion qualifies for the highlight when your text matches either the command's own name or an alternate name registered for it. `/clear` is a case of this. It becomes the highlighted suggestion when you enter its alias, `/new`.